**Top-level `cache_control` on a message thread**

The top-level `cache_control` field asks for prompt caching on each turn of a message thread, the Claude API beta that stores a conversation on the server. The API applies it to the last cacheable block of the request's `messages`. Each turn therefore reads the earlier conversation from the cache and writes the new turn. It is a fixed field, so every request of the thread must carry the same value. This Python SDK request creates the thread:

```python
first = client.beta.messages.create(
    model="claude-opus-5-6",
    max_tokens=1024,
    cache_control={"type": "ephemeral"},
    system="You are a support agent for Acme. Keep replies short.",
    messages=[{"role": "user", "content": "Hi! I have a question about an order."}],
    thread={"type": "create"},
    betas=["message-threads-2026-08-12"],
)
```